A property-management app lets Claude write a script that looks up rent payments. The first request succeeds and asks for a lookup. The developer runs it and sends back the history plus the result, and the Claude API rejects the request. He had treated the container ID as an optional extra.

With programmatic tool calling, Claude's code runs in a code execution container (tool version `code_execution_20260120` or later) and pauses when it calls one of your tools. While such a call is waiting for its result, the container ID is required on the continuing request, and the API refuses the request without it. The ID comes from the `container` field of the paused response. In the Python SDK:

```python
response = client.messages.create(
    model="claude-opus-5-6",
    max_tokens=4096,
    container="container_xyz789",  # from the paused response
    messages=history_with_tool_result,
    tools=original_tools,
)
```

The two variables hold his full conversation and the unchanged tools array.